The incident.io connector is listed in the Claude marketplace on claude.com, where it carries an "Add to Claude" option. Its tagline reads "See and manage everything in incident.io". According to the listing, the connector lets users manage their full incident.io workspace from one place, so they can work with it from Claude without switching tools.